A market researcher named Hana wants her agent to search the web and open the pages it finds. She does not want it hopping onward through links that appear inside those pages, and so far she has only asked for this in the system prompt.

Claude Managed Agents (beta, header `managed-agents-2026-04-01`) has a setting for it on the web_fetch tool. `url_sources.server_tool_results` chooses which of the web_search and web_fetch tools' results contribute URLs that may be fetched. It accepts `"all"` (the default), `"none"`, or an `only` or `except` list, in which each name must be `"web_search"` or `"web_fetch"`. Hana puts this in the `tools` array of `POST /v1/agents`:

```json
{
  "type": "agent_toolset_20260401",
  "configs": [{
    "name": "web_fetch",
    "url_sources": {
      "server_tool_results": {
        "type": "only",
        "tools": [{"type": "tool_reference", "name": "web_search"}]
      }
    }
  }]
}
```

Search results now contribute fetchable URLs, and web_fetch results do not. User messages and custom tools' results have their own fields, `user_input` and `client_tool_results`.